**AdWhispr Ads & Marketing Agent: an overview**

AdWhispr Ads & Marketing Agent is a plugin in the Claude marketplace, listed at claude.com/marketplace/plugins/adwhispr-ads-marketing-agent. Its listing describes two kinds of work. The first is operating ad accounts that belong to the user: launching, managing and optimizing them from a chat. The second is research, which covers the ads of any brand and not only the user's own.

The listing names the situations the plugin is meant for. Several concern campaigns that already exist: seeing how they are doing, finding wasted spend, pausing or resuming one, and changing a budget or targeting. Another is launching a new campaign. The remaining case is competitive, where a user asks who their competitors are and what ads are working.

For the account work, the plugin connects the user's own accounts on six platforms: Meta (Facebook and Instagram), Google, TikTok, X, ChatGPT Ads and LinkedIn. According to the listing, the connection gives real spend, clicks and conversions. Google Search gets one additional capability, keyword-level diagnostics.

Under the heading "What's included," the listing shows six items by name:

- `ads-manager`
- `agency-multi-account`
- `brand-vs-brand`
- `budget-reallocation`
- `campaign-review`
- `chatgpt-ads`